Support staff at a property management software vendor receive screenshots of failed Claude configuration edits. The screenshots show only the message text, and two refusals look almost identical.

These are `400` Bundle errors from the Claude Tag API, which is in beta for Claude Enterprise organizations only. They concern customer-managed encryption keys (CMEK). The code `cmek_operation_unsupported` carries one of two messages, where braces mark a part that varies:

```text
{field}: entries cannot be added through this API for an organization that uses customer-managed encryption keys
```

```text
this API stores no {credential or domain} for an organization that uses customer-managed encryption keys
```

The messages for `cmek_not_ruled_out` match these except that they say "may use" in place of "uses". Showing `error.details.error_code` next to the message removes the need to spot that wording. Either way, the Anthropic account team can say what the organization can change.